Whether a team reaches Claude through Microsoft Foundry, Claude Models on Google Cloud (Google managed or Anthropic managed), Claude Platform on AWS, Amazon Bedrock including bedrock-runtime, or the Claude API directly, it can send requests with thinking switched off, provided the model supports that. On every one of these platforms the availability is stable rather than beta. As for zero data retention (ZDR), turning off thinking qualifies, with the caveat that Covered Models are subject to restrictions.